Claude Academy's course on building an MCP server is meant for developers who want to connect Claude to an API. An MCP (Model Context Protocol) server provides that connection. The course expects those developers to be able to read Python and to have called an HTTP API at some point before starting.